**Proving the client's identity with a key**

Kwame's team registered their test client with a key pair, and he has no shared password to paste into the MCP Inspector. His MCP server uses enterprise-managed authorization, in which the Inspector exchanges a sign-in at the enterprise identity provider for an ID-JAG and redeems it at the resource authorization server.

He should set **Resource AS Client Private Key** (`oauth.clientPrivateKey`). It accepts a PKCS#8 PEM or a private JWK. With it, the redemption authenticates through `private_key_jwt` (RFC 7523) and sends no client secret.

The order of preference matters when teammates have different setups. The key is used when present. Without a key, the Inspector uses a configured client secret. With neither, the client is public. The key counts as a secret and is kept in the secret store like a client secret.